A device or drug name can contain capital letters, spaces and special characters, so a clinical trial protocol workflow needs a cleaner form of it for file management. Lowercasing the name, swapping each space for a hyphen and stripping special characters turns "CardioSync Pacemaker" into "cardiosync-pacemaker" and "Pembrolizumab" into "pembrolizumab". Claude is instructed to apply these rules during initialization in the clinical-trial-protocol skill (file `references/00-initialize-intervention.md` in Anthropic's anthropics/healthcare repository on GitHub), and the result is called the intervention identifier.